**Why database migration was priced out, and how Caylent responded**

Caylent is a cloud consultancy in North America and an AWS Premier Tier Services Partner. More than 1,200 customers rely on it to build and run their systems on Amazon Web Services. Much of that work consists of moving customer systems onto AWS and modernizing what already runs there, and database migration was the sharpest pain.

The cost came from stored procedures. Moving from a legacy commercial database to a modern open-source database on AWS requires translating thousands of them one at a time. Anthropic's case study of Caylent puts the effort at roughly four hours per procedure, done by engineers fluent in both platforms, an expertise that is rare. A single migration can therefore exceed 10,000 engineering hours before one workload is validated. Many Caylent customers deferred the project entirely, and their technical debt compounded.

Assessments for cloud migrations had a similar bottleneck. Mapping application and server dependencies for a mid-sized environment consumed months of analysis before any server moved. "Human bandwidth set a hard ceiling on how many engagements we could accurately scope," the Caylent team explained.

Caylent's answer was Caylent Accelerate™, an agentic delivery system that runs hundreds of Claude instances in parallel. According to the case study, it finishes migrations in days instead of months. Accelerate addresses the scoping problem as well, because Caylent runs it before a contract is signed. That early run takes hours rather than weeks and yields three things: a complexity breakdown, a time estimate and projected savings. The first sales conversation with the customer then starts from evidence.